**Q: We switched on a mod for all our members through claude.ai, so that one is safe once we set `allowManagedModsOnly` in Claude Code, right?**

It isn't. With `allowManagedModsOnly` set in Claude Code managed settings, the built-in guard sorts installed mods (plugins that run code inside Claude Code) into two groups. A mod that counts as your organization's isn't checked and keeps running. Every other mod counts as a user's and is refused, and that group includes a mod your organization turns on for its members on claude.ai. Check which of your mods count as the organization's before you deploy the option, because if none does, no installed mod runs its hooks.